Noor runs her bank's LLM gateway, which serves three Sonnet models. She wants to decide which one handles a sub-agent that asks for `sonnet` while a developer is working with an Opus model.

Claude Desktop on third-party (3P) reads two optional fields on each model object in the gateway's `/v1/models` response. `anthropic_family_tier` marks the Claude tier that a model serves, such as `sonnet` or `opus`. The app and its sessions turn to the marked model whenever they need that tier, even when the user picked a different model. When several models share a tier, `is_family_default: true` names the one to use.

Noor tags all three models with the tier and adds both fields to her preferred model's object:

```json
"anthropic_family_tier": "sonnet",
"is_family_default": true
```

The fields do nothing if the app skips the `/v1/models` call.